On busy mornings Kenji, a support lead at a bike-rental company, asks his email assistant to triage complaints. It suggests a good next step, and then he has to retype the recipient and subject himself. Later, when something goes wrong, nobody can reconstruct what ran.

Both problems are covered by Actions in the Claude Agent SDK email-agent demo. An Action is a specific operation shown in the chat interface, and clicking it directly executes code with all parameters pre-filled, so Kenji has nothing to retype. He should read the button first, because the click runs the operation.

The code behind an Action has access to email operations, AI and external APIs, so a single click can go beyond moving a message. Every execution is logged as well, for audit trail and debugging, which gives his team a record to check afterward.